In the run history of a Claude Managed Agents scheduled deployment (beta header `managed-agents-2026-04-01`), `session_rate_limited_error` concerns the trigger, the attempt to create a session at a cron occurrence. A rate-limited trigger is recorded immediately under this error type and gets no retry; the schedule tries again at the next occurrence. Rate limits that API calls hit inside a session already running are a separate matter, handled by the session itself. This Python SDK loop finds the rate-limited triggers:

```python
for run in client.beta.deployment_runs.list(deployment_id=deployment.id, has_error=True):
    if run.error.type == "session_rate_limited_error":
        print(run.created_at, run.error.message)
```